**Answering a question from a running MCP task**

Suppose a task on a Model Context Protocol server pauses at an approval gate and needs a confirmation. Under the Tasks extension, the task's status becomes `input_required`, and the pending requests are listed in a map called `inputRequests`. The client shows them to the user or the model and collects the answers. The method that delivers those answers back to the server is `tasks/update`.